**Q: My company has an internal API that nobody outside has heard of. Is there any way to let Claude talk to it, or does Claude only work with big-name services?**

It doesn't have to be a well-known service. An MCP server can connect Claude to any API that you have access to, and an API your own team built counts. MCP is short for Model Context Protocol, an open-source standard. The condition is access: the API has to be one you can use yourself. If you want a guided route, Claude Academy has a course at academy.claude.com/courses/build-an-mcp-server that shows how to build an MCP server for an existing API.